The recruiting manager at a hospitality group supports a dozen hiring managers. Some arrive at the first call with a thorough brief, others with a job title, so the call is often spent collecting basics. She has already tuned Claude Cowork's intake to her standards, but only she benefits from it.

Sharing the skill extends it to everyone. `/recruiting-pipeline`, from the Human Resources plugin for Claude Cowork, runs the hiring-manager intake and produces a role specification. Once customized, it carries her intake questions, her leveling guide and her spec template. When she shares that customized skill with her teammates, every hiring manager runs the same intake. The timing changes for recruiting too: a complete spec arrives before the first call instead of after it.